**Chart addresses `tunnel` and `mcp-tunnel`**

`tunnel` in the chart address identifies chart 3 of the MCP tunnel Helm chart for Claude Enterprise, and `mcp-tunnel` identifies chart 2. When setup logs `this release runs chart 2.x, and this is chart 3.x`, pick one. For chart 3, follow the upgrade from research preview with a new `values.yaml`. For chart 2, use the address with `mcp-tunnel`, whatever your install is named, and leave `tunnel.connectTokenSecret` out of your values.